A real-estate listing assistant calls the Claude API, and its admin has been told to agree to Anthropic's terms for offering zero data retention (ZDR) to the agencies that use it. She can't find where the agreement lives.

The **Platform Zero Data Retention terms** are accepted in the Verification Portal, by an admin of the organization that creates the user profiles. For an organization on the Claude API, she signs in at https://portal.anthropic.com/programs/platform-terms and selects the organization. The terms are under **Programs**.

A company that uses Amazon Bedrock takes a different first step and starts in AWS instead. In both cases the team should review how to separate eligible traffic from other traffic before accepting, since early acceptance can give ZDR to customers who aren't eligible.